At a public library, Tomás keeps a handout of recent software changes for his weekly digital skills class. He sorts items by product, feature and kind of account. A student mentioned that shared Claude work can now be joined from a login with a different email address, and Tomás wants to file the item correctly.

The Claude changelog entry is titled "Accept artifact invites with your existing Claude account" and is dated December 10, 2026. It carries three labels: the product is Claude, the feature is Artifacts, and the account type is Individual.

For the handout's summary line, Tomás notes what the entry says. A person invited at an address they don't use with Claude can accept by opening the invite while signed in to their existing account. The artifact's owner must be on a Pro, Max, or Ultra plan, and company domain restrictions still apply.